**Self-check exercises on Claude geo controls, with answers**

**1.** You submit work through the Claude Batch API and want some requests on US-only infrastructure and the rest routed globally. Do you need two batches?

*No. The Batch API supports `inference_geo`, the parameter that selects where inference runs, and each request inside one batch can carry its own value.*

**2.** A request to a model released before Claude 4.6 includes `inference_geo`. What happens?

*The API returns a 400 error, since those models lack support for the parameter. Their usage is billed at standard pricing.*

**3.** Name the scope of the legacy global routing opt-out and what took its place.

*It was an organization-level setting that kept all requests on US-based infrastructure. Its replacements are `inference_geo` (`"us"` or `"global"`) on each API call, and the workspace settings `default_inference_geo` and `allowed_inference_geos`, which enforce policy for every key in a workspace.*

**4.** A workspace migrated from that opt-out no longer has the same data residency requirements. Which two edits enable global routing and its better performance and availability?

*Include `"global"` among the allowed inference geos, and make `"global"` the `default_inference_geo`.*

**5.** Where in the Claude Console do you confirm workspace geo, the location for data at rest and endpoint processing?

*On the Create workspace page, `platform.claude.com/settings/workspaces/new`, reached by clicking **Create workspace** from `platform.claude.com/settings/workspaces`. Enter a name, check the **Workspace geo** field, and click **Create workspace**.*